**Do I still need my own cron box to kick off a nightly Claude Managed Agents run?**

You don't. Claude Managed Agents has scheduled deployments, which run an agent on a cron schedule. With one in place, the agent starts sessions by itself, so your own scheduler doesn't have to create each session.

This fits recurring work that is tied to the clock. A nightly summary of open issues or a weekly report are typical shapes: you express the timing as a cron schedule, and the scheduled deployment runs the agent at those times. For your nightly job, a scheduled deployment takes over the triggering that the cron box was doing.